Priya, a junior engineer at a publishing startup, was handed a ticket that says only "add a text editor to the article page." She knows there are several decisions hiding in it, but not what they are or in what order to make them.

The CKEditor plugin for Claude covers the full setup workflow for CKEditor 5, a rich-text editor for JavaScript projects. The steps it handles are choosing an install method (npm, CDN or ZIP), selecting an editor type, wiring up framework wrappers, configuring plugins and toolbar items, loading CSS, and setting license keys. License keys are covered for both the free edition, which is under the GPL, and the premium edition. Priya can ask Claude to set up CKEditor 5 in her project, and the plugin guides her through these steps rather than leaving her to discover them one at a time.